**Can Terraform tell me whether our organization has Anthropic's Compliance API switched on?**

Yes. The Anthropic Terraform provider, developed in the GitHub repository anthropics/terraform-provider-anthropic, includes a data source named `anthropic_compliance_settings`. A data source is Terraform's way of reading existing information into a configuration, and this one reports whether the Compliance API is turned on for the organization. The answer comes back in its read-only `state` attribute.

To get the data source, install the provider with `terraform init` from a configuration that uses the official address:

```hcl
source = "anthropics/anthropic"
```

Keep in mind that the provider is public beta software, and Anthropic warns that breaking changes may require updates to your configuration.